The pre-migration review for a research preview MCP tunnel in Claude Enterprise consists of four questions, answered before any migration path is followed. Does the organization have access to MCP tunnels? Was a Tunnels API key used for the install? Does the organization's IP allowlist have an entry for each install that uses a connect token? Does the tunnel have a Beta token? The research preview tunnel in claude.ai keeps working while an administrator goes through them.